An architecture firm's internal tool has an agent compile material schedules. To get them out, the developer tells the agent to print each schedule in its final reply, then cuts the text apart with string matching in TypeScript.

Claude Managed Agents has a more direct route. Files that an agent writes to `/mnt/session/outputs/` during a session (one run of the agent) can be retrieved afterwards through the Files API in two steps: list, then download.

```typescript
const files = await client.beta.files.list({
  scope_id: session.id,
  betas: ["managed-agents-2026-04-01"],
});
for (const f of files.data) {
  if (!f.downloadable) continue;
  const resp = await client.beta.files.download(f.id);
}
```

She can drop the string matching, ask the agent to save each schedule in that folder, and fetch the results with these beta calls. The `downloadable` check skips mounted input files, which share the list. If the list is empty just after `session.status_idle`, she retries once or twice.